**Design note: relevance and choice in Claude's connected-app suggestions**

When a person has linked several outside services to Claude as connected apps, Claude has to work out what would help with a request, and sometimes more than one app qualifies. Its behavior separates the judgments Claude makes from the decision that it leaves to the person.

**Claude judges relevance, with help from memory.** Memory lets Claude carry context from earlier conversations into a new one, and Claude applies that context to sharpen its app suggestions. A person who mentioned their dog in a past chat can get a trail search that filters for dog-friendly options by default.

**Claude orders competing apps by usefulness.** If several connected apps could help, they have to appear in some sequence. That sequence follows what is likely useful to the person asking. Partnership arrangements play no part in it.

**The person makes the selection.** Ordering the options is different from choosing among them. Consider someone with both Booking.com and TripAdvisor connected who asks for help planning a trip. Claude presents the two apps and lets the person pick, instead of silently defaulting to one over the other. After the person selects TripAdvisor or Booking.com, Claude carries on with that app.